**Why Pacific Community Ventures trains its own lending model**

Pacific Community Ventures (PCV) is a community development financial institution, or CDFI, based in the Bay Area. As a mission-driven lender, it backs small business owners whom traditional banks overlook, with the aim of creating good jobs. Its research and data work reaches nationally.

The origin of CDFIs explains PCV's approach to AI. Speaking with Anthropic in June 2026, CEO and President Bulbul Gupta said the industry was intentionally created about 35 years earlier to serve low- and moderate-income entrepreneurs and communities. Banks and traditional financial institutions had historically excluded these borrowers, or did not write checks small enough to reach them. In Gupta's view, importing a financial model built on what traditional finance counts as success "would disrupt the whole point of the existence of our field." PCV therefore trains its model on its own inclusive lending data. Gupta described the result as "designed for us, by us, with us."

Chief Data Officer Sachi Shenoy explained the technical side. PCV's financial model uses a machine learning classifier whose training data comes solely from PCV's lending history. The same principle applies to a cohort of other CDFIs that PCV is helping to build customized financial models: each model learns only from that institution's own historical data.

A larger effort extends the idea across the field. In June 2026 PCV launched a data commons, a shared pool of lending data, and invited CDFIs around the country to contribute de-identified historical data. Pooling is meant to produce adequate data volume. PCV plans to follow by training a much larger predictive financial model on all the contributed data sets together.